Running short of free key combinations, a DevOps engineer called Sam wants a two-step shortcut in Claude Code: press one combination, let go, then press another.

Claude Code keybindings call this a chord, a sequence of keystrokes separated by spaces. The string `ctrl+k ctrl+s` means press Ctrl+K, release, then press Ctrl+S. In `~/.claude/keybindings.json`, Sam maps it to the `chat:stash` action in the `Chat` context, the main chat input:

```json
{
  "bindings": [
    {
      "context": "Chat",
      "bindings": {
        "ctrl+k ctrl+s": "chat:stash"
      }
    }
  ]
}
```

Timing matters. Each keystroke must come within 3 seconds of the previous one. If Sam pauses longer after Ctrl+K, Claude Code cancels the chord and shows a brief notice saying so, and he has to begin the sequence again.